Two complaints reach the developer of a used-camera marketplace. The listing agent quotes specifications from a rumor blog, and it rewrites seller descriptions that it was only supposed to read. So far the fix has been sterner wording in the prompt.

Claude Managed Agents has configuration for both problems in the prebuilt `agent_toolset_20260401`. The web tools, `web_search` and `web_fetch`, can be restricted by site: the rumor blog goes in `blocked_domains`, or the trusted manufacturer sites go in `allowed_domains`. Any individual tool is switched on or off with `enabled: true/false` in `configs`:

```json
{
  "type": "agent_toolset_20260401",
  "configs": [
    { "name": "write", "enabled": false },
    { "name": "edit", "enabled": false },
    { "name": "bash", "enabled": false },
    { "name": "web_search", "enabled": true },
    { "name": "web_fetch", "enabled": true }
  ]
}
```

The domain settings are added to the two web entries. Under `limited` networking, allowed sites also go in the environment's `allowed_hosts`.